An organization Owner rolling out Claude in Slack needs to explain to staff why Claude behaves differently in `#platform-eng`, in one thread, and in a private chat with an employee.

Claude Tag, Claude working inside Slack, has three nested levels. Identity and access are set at the scope, a container that holds channels. Memory is kept per channel, plus workspace notes shared from public channels. Work in progress lives in each thread, such as one titled "fix checkout latency".

One-to-one DMs with Claude sit outside every scope and run on the individual's own account, which is why a DM differs from a channel. If the Owner wants staff to work with Claude in channels instead, an Owner can turn off DMs for the whole organization.